With the season over, a campground network deleted `agents/firewood-orders.md` from its repository. The next deploy printed a warning, and the agent is still there in the workspace.

That is how `ant apply`, the `ant` CLI command that manages Claude API resources from files, treats a deleted file: the resource stays in place. To remove resources that are still in the lockfile, `claude-lock.json`, but no longer declared in any file, the developer passes `--prune`:

```bash
ant apply --prune
```

Pruning archives the resource, except for a skill, which it deletes. Renames need the same cleanup. A renamed file declares a new resource, and the old one remains until a run with `--prune`. The flag acts only on lockfile entries, because only what's in the lockfile is managed by `ant apply`.